**Q: I administer Claude Code for our company. If I turn on `allowManagedPermissionRulesOnly`, do skills stop working, or do they still get their pre-approved tools?**

What changes is the pre-approval. With `allowManagedPermissionRulesOnly` set in managed settings, Claude Code ignores the `allowed-tools` frontmatter field, which normally lets Claude use listed tools without prompting, in project and personal skills and in certain other sources.

The tools that an affected skill lists aren't banned by this. They go through your organization's managed rules and the normal permission prompt instead.

Check versions before relying on it: for project and personal skills, this behavior requires Claude Code v2.1.282 or later.